The maintainer of an internal HR policy chatbot has been asked to speed up its Claude API calls, with no further detail. Nobody named a number to hit, and nobody mentioned occasional stalls. He isn't sure whether to chase the average case or the worst one.

When optimizing latency in a Claude application, the default measure is the typical wait, meaning the median (p50): the middle request, with half faster and half slower. The default also carries no numeric target. Both defaults give way when slow outliers, a deadline or a specific target are the concern. If employees later report that some answers take far longer than the rest, a higher percentile such as p90 becomes the one to watch. Until then, he measures the median and states that assumption alongside his results.